A developer at a logistics firm built an internal app that starts Claude Code sessions and registers its own shipment-lookup tools inside the same process. He assumed he would have to ask the administrator to approve those tools, since the company filters MCP servers with an allowlist and a denylist.

No approval entry is needed. Claude Code normally runs three policy checks before loading an MCP server: it merges the lists, checks `deniedMcpServers`, then checks `allowedMcpServers`. In-process servers with `type: "sdk"`, which the app starting the session registers, skip all three. His tools therefore load without an allowlist entry, and a denylist entry would not stop them either, which his administrator should know. The desktop app's connectors are the exception: they are not part of this exemption and come under separate controls for how connectors reach Claude Code.